Every time a coworking chain opens a location, its developer writes the same Claude configuration into the new site's Slack channels, one after another. Most of that copying is unnecessary, because Claude Tag settings, which control whether Claude is on in Slack and how it behaves, are inherited. A channel takes its values from its workspace and from the organization's Slack defaults, which an organization owner sets in claude.ai.

With the Claude Tag API (beta, Claude Enterprise organizations only), the developer changes the workspace once, and every channel without a value of its own follows. In Python:

```python
client = anthropic.Anthropic()

workspace = client.beta.organization.claude_tag.slack_workspaces.update(
    "slws_011CZkZnWa7xPc3uJfZe5LgT",
    settings={"guest_policy": {"type": "restrict"}},
)
```

This policy stops Claude from answering while a Slack guest is in a channel, and changing it can end running sessions in channels that inherit it. Instructions behave differently: a channel adds its own to the workspace's.